**A refusal moments after a customer links**

Suppose that a customer's code exchange finished three seconds ago, the connection status reads `connected`, and the first request billed to them is refused. New connections in Claude Platform OAuth linked billing (beta) normally function immediately, yet one may need roughly 10 seconds from the exchange. Hold off until that point and make a single further attempt. The error in this situation is 403 `user_profile_billing_not_authorized`. Outside this brief window, an unchanged request that drew a `402` or `403` gains nothing from being resent until the underlying cause is gone.